**Lifetimes and dependencies in Claude Managed Agents**

Three resources take part when work starts in Claude Managed Agents, a beta feature: an agent, an environment and a session. The session depends on the other two. In the C# SDK, `client.Beta.Agents.Create` and `client.Beta.Environments.Create` each return an object with an `ID`, and `client.Beta.Sessions.Create` receives those IDs as `Agent` and `EnvironmentID`. The agent and the environment therefore have to exist first.

An agent's definition carries its model, its system prompt and its tools. The model is wrapped in a `BetaManagedAgentsModelConfigParams` whose `ID` names it, the prompt is assigned to `System`, and `Tools` is a list.

```csharp
using Anthropic.Models.Beta.Agents;
using Anthropic.Models.Beta.Sessions;

// Setup, once. `toolset` is an agent toolset built earlier.
var agent = await client.Beta.Agents.Create(new()
{
    Name = "Coding Assistant",
    Model = new BetaManagedAgentsModelConfigParams { ID = "claude-opus-5-6" },
    System = "You are a helpful coding assistant.",
    Tools = [toolset],
});

// `environment` came from client.Beta.Environments.Create.
var session = await client.Beta.Sessions.Create(new()
{
    Agent = agent.ID,
    EnvironmentID = environment.ID,
});
```

The `using` lines follow a pattern: a type lives in the namespace named after its resource. Environment types are in `Anthropic.Models.Beta.Environments`, and types for `client.Beta.Vaults` are in `Anthropic.Models.Beta.Vaults`.

Agents are persistent. One creation is enough, and later sessions name the same agent by its ID. The recommended way to manage definitions keeps them out of application code: agents and environments are written as version-controlled files, and the command `ant apply` syncs them. A program that has to create them through the SDK should do so in a setup step and store the returned IDs.